**As I read it, the Chief of Staff Agent in claude-cookbooks has its Financial Analyst and Recruiter wired straight to the main agent. Correct?**

Not quite. In the architecture diagram for the Chief of Staff Agent, an example in Anthropic's claude-cookbooks repository, the main agent reaches its two subagents through the Task tool. The path runs from the Chief of Staff Agent to its tools, from the tools to the Task tool, and from the Task tool to the Financial Analyst and the Recruiter. The Mermaid text in `flow_diagram.md` expresses the last step as `Task --> FA[Financial Analyst]` and `Task --> Recruiter[Recruiter]`. You have the names right: those are the two subagents. Each of them runs Python scripts, drawn as a separate "Python Scripts" node below each subagent.